Before delegating a complicated job to an AI model, a team lead asks herself how much she must spell out: every step, or just what she wants and why? Yoav Orlev, Head of Product at the vibe-coding platform Base44, gave his view for Claude Fable 5 in Anthropic's July 2026 customer story. He compared working with Claude Fable 5 to working with a senior engineer, who only needs to be briefed on the goal and the why. A junior engineer, by contrast, needs every step specified and constant checking. His reason for the comparison was that Claude Fable 5 was the first model his team tested that could reason as if it had an understanding of how software is built. Orlev's team still reviewed, tested, and approved the model's code before shipping it.